# Leadership and AI Adoption at Cox Communications

Cox Communications, a company of 15,000 colleagues, offers a case of how executives shaped an AI rollout. President Mark Greatrex and Eric Pace, who leads the company's Center of Excellence for AI, discussed it in a Q&A with Anthropic dated June 25, 2026.

Pace ranked the obstacles to adoption in order: literacy comes first and leadership support second. His argument was that the needed adoption does not arrive unless leaders talk about AI, use it, and demonstrate in public that it exists to amplify the work people do and is not there to take their jobs.

Setting priorities was one form that support took. When the Center of Excellence was created in 2024, Greatrex gave it three requests. He wanted AI to accelerate profitable revenue growth, the company's number one priority, to step-change customer experience, and to take real cost out of operations. Within that framework of revenue growth, experience and expense, Pace said, the team had carte blanche to find the best ways to obtain the benefits. He contrasted this with most companies he talks to, which pursue efficiency AI; Greatrex pushed Cox to attend to top-line growth and experience as well. Governance narrowed the field, letting the team reject many ideas and concentrate on those it believed would deliver real benefit.

Personal use was another form. Greatrex said he tries to model behavior and uses Claude all the time as a thought partner, which he said makes him more creative and more productive. Pace reported using Claude Code for pretty much everything and Cowork for long-running research tasks, and he said he had built a personal-brand engine in Cowork.